"Why is the suggested model always empty?" asked the maintainer of a code review bot, looking at refusals from `claude-opus-5-5` that no backup model had picked up.

The bot relies on server-side fallback, the beta (`server-side-fallback-2026-07-01`) on the Claude API and Claude Models on Google Cloud (Anthropic managed) that retries a refused request on another model. The API returns the previous model's refusal with `stop_details.recommended_model` set to `null` in five cases:

- A workspace rate limit of 0 blocks the fallback model.
- The refusal's category is excluded.
- Default routing has no model for the category.
- A tool-use block is open in a stream.
- A compaction summary was declined.

A `null` doesn't say which of the five applied, so the maintainer checks each one against the request and the workspace. A rate-limited or overloaded fallback model would have been named in the field.